**Does a workspace's use of your bucket leave anything bound to the organization?**

Yes. What triggers it is a workspace having used the Amazon S3 bucket as customer-owned storage for Enterprise Frontier Safeguards (EFS), which is in beta. From then on, three things are to be treated as tied to your organization: the bucket name, the KMS key, and the IAM roles that give Anthropic access to the bucket.